**Decision guide: reusing an outside counsel review in Claude Cowork**

After a first review of a law firm's billing and budget drift in Claude Cowork, there are four ways to carry the work forward. The choice depends on what needs to be reused.

**You will review another firm and want the same context.** Save the working folder as a project in the Claude desktop app. Your guidelines, instructions and memory stay attached for the next firm review.

**The prompt now produces the review you want, and you want that method fixed.** Make a skill. Tell Claude your variance thresholds and talking-point format, then send:

```
Make what we've done in this task so far into a skill called /counsel-spend-review.
```

Review the result, and save it if Claude hasn't done so already.

**The prep should be ready without a manual run each month.** Use a scheduled task, either by opening **Scheduled** in the sidebar or by asking Claude:

```
Set up a scheduled task for the 1st of each month at 8am: run /counsel-spend-review for every firm on the panel and write the variance table and talking points to a subfolder named for the firm.
```

If the task uses a folder on your computer, keep the computer on and awake with the Claude desktop app open.

**Several people run reviews and the results should be consistent.** Share the skill with teammates. It carries your billing guidelines, variance thresholds and talking-point format, so legal ops and in-house owners review every firm the same way.